An organization that distributes Claude Code itself and wants developers held to that version can block both background and manual updates from a Claude apps gateway policy with `DISABLE_UPDATES`. Where halting background updates is the goal, `DISABLE_AUTOUPDATER` does that. Either variable reaches the CLI process through the same mechanism used for telemetry and model-name overrides, the policy's `env` block:

```yaml
code:
  env:
    DISABLE_UPDATES: "1"   # pin versions via your own distribution
```